"Two of my friends at other companies have the same Claude app, and one of them can open her team's shared lists while the other can't. Which will we get?" An office manager at an architecture studio puts this question to the person who runs IT.

The studio uses Claude Desktop on third-party (3P), which sends model inference through a provider the organization configures. On Dec 10, 2026, the Claude changelog announced additions to its built-in Microsoft 365 connector: SharePoint lists and HTML pages, OneNote, sharing links, and coworker contact details in people search.

The organization's admin chooses which of these users can use, and does so through the connector's scope setting. The answer for the studio therefore rests with its own admin. OneNote has an extra condition: admins add its new permissions to scope after every computer has version 19.9903.0 of the Claude desktop app.